For OAuth implementation details from Zoom's own samples, four GitHub repositories are offered as official references:

- https://github.com/zoom/oauth-sample-app
- https://github.com/zoom/server-to-server-oauth-token
- https://github.com/zoom/server-to-server-oauth-starter-api
- https://github.com/zoom/user-level-oauth-starter

Two of the four have server-to-server in their names, and one has user-level. All four are named by the oauth skill of the Zoom plugin, a partner-built Claude plugin for Zoom integrations kept in the anthropics/knowledge-work-plugins repository.